An Update Bundle Credential request in the beta Claude Tag API normally leaves omitted fields unchanged, but the secret must be included in two cases. One is an update that lets the credential match requests it did not match before. The other is an update that changes a setting in `auth`. The endpoint is `POST /v1/organizations/claude_tag/bundles/{bundle_id}/credentials/{credential_id}`.